At a stand-up for a library catalogue search assistant running on Claude Opus 4.8, two questions get merged into one ticket: "What kind of identifier is our model string?" and "How long will this model be around?" The assignee expects one page to settle both.

Claude Platform splits them. "Model IDs and versioning" handles the first question by explaining how model IDs, aliases and pinned snapshots work:

```
https://platform.claude.com/docs/en/about-claude/models/model-ids-and-versions
```

"Model deprecations" handles the second, listing lifecycle status and retirement commitments for every Claude model:

```
https://platform.claude.com/docs/en/about-claude/model-deprecations
```

The ticket is best divided the same way. Understanding `claude-opus-4-8` as an identifier is a versioning matter. That Claude Opus 4.8 is Active (legacy), retiring not sooner than May 28, 2027, is a lifecycle matter.